**Q: Shortlisting context-aware Claude models for a new project. Is availability an issue for either one?**

For one of them, yes. Context awareness, where a model tracks its remaining context window during a conversation, exists only on Claude Sonnet 4.5 and Claude Haiku 4.5. Claude Sonnet 4.5 is retired on Anthropic-operated platforms, and Anthropic's Model deprecations page gives its retirement date and recommended replacement.

That retirement doesn't settle the question for partner-operated platforms, which set their own retirement schedules. If you reach Claude through a partner, check that partner's schedule for Claude Sonnet 4.5. Should you pick a different model, task budgets (in beta) give it an explicit budget, provided it supports them.